The option labeled **Anthropic managed** in the Google Cloud console is Claude Models on Google Cloud (Anthropic managed). Its management console is the Claude Console at `platform.claude.com`, which you open from the Google Cloud console. Three IAM roles grant access to this offering:

```text
roles/claude.admin
roles/claude.user
roles/claude.viewer
```